To tell OpenID Connect issuers apart in the logs of a self-hosted Claude Managed Agents server, look for the label that the operator gave each one. The same label is also stored with resources, as part of the creator that the server records for each of them. It comes from the required `name` field of the issuer's entry in `auth.issuers`, the list of issuers whose single sign-on tokens the server accepts. No default label exists.